**My CRM has nothing in it yet. I'm guessing Claude will say so and let me pick what happens to my call notes, rather than filling it up?**

That's what the `crm-autopilot` skill in Anthropic's small-business plugin calls for. When the CRM has no contacts or deals, Claude is to tell you it looks brand new and offer a choice: keep the call log in the spreadsheet CRM until the CRM is populated, or, on HubSpot, start HubSpot's own setup. The skill's example wording is: "Your CRM has no contacts or deals yet — it looks brand new. I can keep this call log in the spreadsheet CRM until it is populated (on HubSpot, I can also start its own setup). Which?"